**Q: I've always used `"type": "enabled"` for thinking. Can I just attach `block_binding` to that when testing preserved thinking on Claude Fable 5.2 and Claude Sonnet 5.5?**

Switch to `adaptive`. On a model that runs the preserved-thinking check, which matches replayed thinking blocks to their earlier conversation, that is the thinking type to pair with `block_binding`. On Claude Fable 5.2, `enabled` is a 400. On Claude Sonnet 5.5, the `"between_tools"` type rejects `block_binding`, so replay those requests as `adaptive` too.

```json
"thinking": {"type": "adaptive", "block_binding": {"prefix_mismatch_behavior": "drop_block"}}
```

The Claude API request also needs the beta header `anthropic-beta: thinking-binding-controls-2026-08-01` for the object to be accepted.